**Session deleted while an approval prompt is open**

*Suppose a colleague deletes or terminates our Claude Managed Agents (beta) session mid-run. What should the Python client do with prompts and tools in flight?*

Cancel them. Anthropic's reference loop (Python 3.11+, `anthropic` 2.19.0+) empties `calls`, its dictionary of pending tool calls:

```python
case "session.status_idle":
    done = event.stop_reason.type != "requires_action"
    if done:
        calls.clear()
case "session.status_terminated" | "session.deleted":
    calls.clear()
```

Clearing doesn't cancel anything directly. The task update that follows compares running asyncio tasks with the calls still pending, finds none left, and cancels open approval prompts and running tools. The same clearing happens when a turn ends with a stop reason other than `requires_action`, while an idle event with `requires_action` leaves pending calls in place.